`allowed-tools` is the field in a Claude Code plugin command's frontmatter (the block between `---` lines at the top of the command file) that pre-allows MCP (Model Context Protocol) tools. It holds an array of full tool names. One entry is enough for a single tool, and several can share the array, separated by commas, as in this example from the plugin-dev tool-usage reference:

```markdown
---
allowed-tools: [
  "mcp__plugin_asana_asana__asana_create_task",
  "mcp__plugin_asana_asana__asana_search_tasks",
  "mcp__plugin_asana_asana__asana_get_project"
]
---
```